**What does the multi-turn loop look like in Python for testing thinking-block binding with the beta Messages method?**

Append the user turn, call `client.beta.messages.create` with the beta, then append the whole `response.content` so thinking blocks stay in the history. Passing `anthropic.omit` leaves `system` out until the last turn, where adding it changes the prefix (the content before earlier thinking blocks) on purpose.

```python
import anthropic

client = anthropic.Anthropic()
user_turns = [
    "How many positive integers below 500 have exactly 6 positive divisors?",
    "How many have exactly 8?",
    "How many have exactly 10?",
]
messages = []
for turn, user_turn in enumerate(user_turns, start=1):
    messages.append({"role": "user", "content": user_turn})
    response = client.beta.messages.create(
        model="claude-opus-5-6",
        max_tokens=16000,
        thinking={
            "type": "adaptive",
            "block_binding": {"prefix_mismatch_behavior": "drop_block"},
        },
        system="Answer briefly." if turn == len(user_turns) else anthropic.omit,
        messages=messages,
        betas=["thinking-binding-controls-2026-08-01"],
    )
    messages.append({"role": "assistant", "content": response.content})
    print(turn, response.input_transformations or [])
```

The printed entries show which blocks `claude-opus-5-6` requests had dropped, and why.